For five seconds after each finished reply, a sailing-weather briefing app keeps the live-typed text in memory in case a late fragment shows up. It also checks whether a reply has been announced twice. Both safeguards were guesses about Claude Managed Agents.

Event deltas (beta, header `managed-agents-2026-04-01`) come with a guarantee that makes both unnecessary on a given connection. A connection emits at most one `event_start` for each `event_id`, and the buffered event is the last thing that connection delivers for that `id`.

So the moment the buffered `agent.message` arrives, the app matches it by `id`, deletes the accumulated preview and renders the message's content in its place. No timer is needed. The guarantee is stated per connection. The app still handles `span.model_request_end`, which closes a preview whose buffered event never came because the turn errored or was interrupted.